The freshness banner on the morning-plant-pulse dashboard, part of Anthropic's Claude for Manufacturing plugin, reports missing or stale data. It goes directly under any safety block, leads the Today panel when no safety block exists, and is never reduced to a footnote. A missing or stale export takes the banner's first row with a `--critical` or `--warn` pill. A day stored as `data_complete: false` gets one sentence, such as: "Downtime export did not land. Availability, OEE and downtime are not computed for Aug 31."